Next quarter, a sports-commentary generator moves from Microsoft Foundry to Claude Models on Google Cloud (Google managed). Its retry code resends refused requests to another model at a discount, and the only beta header in the codebase is `server-side-fallback-2026-06-01`. The migration checklist says nothing about headers.

It should. The discount is fallback credit, a beta Messages API feature that bills previously cached content at the read price when a retry carries the refusal's token. The `server-side-fallback-*` headers enable it on Microsoft Foundry, but they are not listed for Claude Models on Google Cloud (Google managed), Amazon Bedrock or Amazon Bedrock (bedrock-runtime). Those three platforms list `fallback-credit-2026-07-01` and `fallback-credit-2026-06-01`.

Switch to `fallback-credit-2026-07-01` on both the first request and the retry. After the move, check that the retry's `usage` shows this:

```json
"fallback_credit": { "status": { "type": "redeemed" } }
```